**Service account (Linked billing)**

A service account is a non-human account inside your Claude organization, and it is the identity under which your back end calls the Claude API. In Linked billing, the Claude Platform beta through which customers pay for your product's Claude usage from their own Claude organization, one service account gets a special role. You choose it as the operator of your OAuth app, and it becomes the operator service account. No other account can bill the customers linked to that app.